`subagents: {"type": "disabled"}` is the broad switch on a Claude Managed Agents (beta) agent of type `multiagent_20261001`. It turns off agents that the coordinator defines itself, and it also turns off the roster, the declared set of agents that the coordinator may delegate to. That makes it the wrong choice whenever the roster should remain usable. The nested setting has the narrower effect:

```
subagents: {"type": "disabled"}                 # roster off as well
subagents.inline_agents: {"type": "disabled"}   # roster kept
```